**If a platform doesn't return a NAV or a commitment amount, does Claude fill in an estimate?**

No. The alts-brief skill in the Claude for Financial Advisors plugin tells Claude never to fabricate commitment amounts, NAVs (net asset values), call or distribution history, fund names, or performance metrics. When a value is missing, the brief marks it in one of two ways: "not available" or "— pending [source]", where the bracket stands for whatever the figure is waiting on. A guess is never allowed in its place. An advisor reading the position table therefore sees the gap labeled rather than covered by an invented number.